**Push-based and pull-based integration**

Push-based integration, which uses webhooks, and pull-based integration are the two main approaches to connecting with an external system, according to the evaluation set in the Claude Cookbook's Retrieval Augmented Generation guide (July 2, 2024). The push-based option scales better, but it requires exposing a public endpoint, and that has security implications. The pull-based option takes less effort to implement. Its drawback is lower efficiency, since it makes unnecessary calls to the system.